Dynamic workflows are enabled by default on a self-hosted Claude Managed Agents server. With this feature, an agent writes scripts, and those scripts execute within the server's own process, with no sandbox around them. This differs from the agent's shell and file tools, which workers run in your sandboxes. Anyone operating the server should review how workflows run on it.